**Q: An MCP tool brings up a form in the middle of my Claude Code session. Which fields does a hook use to answer or refuse it?**

The relevant hook events are `Elicitation` and `ElicitationResult`, which occur during MCP tool execution. Both decide through `hookSpecificOutput` with two fields: `action`, which is accept, decline, or cancel, and `content`, which holds the form field values. A refusal looks like this:

```json
{
  "hookSpecificOutput": {
    "hookEventName": "Elicitation",
    "action": "decline"
  }
}
```

These events also accept the top-level pattern, where `decision: "block"` declines. Use `action` for accepting or canceling, since `"block"` is the only value of the top-level `decision`.